**Q: I added `anthropic-java-bedrock` to Gradle. Is that all Claude in Amazon Bedrock needs? Our PHP, Ruby and Rust folks are asking the same thing.**

For Java, add both `com.anthropic:anthropic-java` and `com.anthropic:anthropic-java-bedrock`, at version 3.27.0. Gradle and Maven both work. The Gradle form is:

```kotlin
implementation("com.anthropic:anthropic-java:3.27.0")
implementation("com.anthropic:anthropic-java-bedrock:3.27.0")
```

The other three languages also take two dependencies each. PHP pairs the Anthropic SDK with `aws/aws-sdk-php`, Ruby pairs it with `aws-sdk-core`, and Rust enables the `bedrock` feature and adds `tokio`.

```bash
# PHP
composer require anthropic-ai/sdk aws/aws-sdk-php

# Ruby
bundle add anthropic
bundle add aws-sdk-core

# Rust
cargo add anthropic --features bedrock
cargo add tokio --features macros,rt-multi-thread
```